**Code review: should we parse Compliance API file IDs at all?**

*A teammate added a function that splits each ID at the underscores to decide which endpoint to call. I have doubts but no argument yet.*

Your doubts are justified. For content downloads and metadata lookups in the Compliance API (Claude Enterprise), an ID is an opaque string: pass it along without interpreting it. The endpoint is determined by the ID's origin, for instance the `files`, `generated_files` or `artifacts` array of a message returned by Get chat messages, and never by its leading characters. Record that origin next to each ID when you collect it, and route on that. One operation is an exception: the prefix does matter when you delete files that Claude gave a user.